# Comparing inventory endpoints in the Datadog REST API

Taking stock of a Datadog org means querying several kinds of object, and they are split across API versions. The table draws on the endpoint reference in the `datadog-api` skill of Anthropic's claude-tag-plugins repository. RUM stands for real user monitoring, and RBAC for role-based access control.

| Object | Version | Overview | Related endpoint |
|---|---|---|---|
| Hosts | v1 | `GET /api/v1/hosts` | `GET /api/v1/hosts/totals` for active and up counts |
| Host tags | v1 | `GET /api/v1/tags/hosts` (all tags by host) | `/api/v1/tags/hosts/{host}` for one host |
| Teams | v2 | `GET /api/v2/team` | `GET /api/v2/team/{id}/memberships` for membership |
| Roles | v2 | `GET /api/v2/roles` (RBAC roles) | none listed |
| RUM | v2 | `GET /api/v2/rum/applications` | `/api/v2/rum/config/metrics` for custom RUM-based metrics |

The entries differ first in their documented parameters. Host listing has seven: `filter`, `sort_field`, `sort_dir`, `start`, `count`, `from` and `include_muted_hosts_data`. The reference gives no parameters for the team, role or RUM application lists.

They also differ in the methods shown. The per-host tag path supports `GET`, `POST`, `PUT` and `DELETE`, and the custom RUM metrics path supports `GET` and `POST`. The team, membership and role entries appear with `GET` alone.

Summary figures are obtained in different ways too. Host counts come from a `GET` on the totals path, whereas RUM events are summarized through `POST /api/v2/rum/analytics/aggregate`, whose request has the same shape as log aggregation.